A tool whose outermost schema offers a choice between two input shapes, say lookup by order ID or lookup by customer ID, needs reworking before it becomes a custom tool in Claude Managed Agents (beta). A tool whose schema merely carries a `title` or sets `additionalProperties` needs no change on that account, because the API accepts such JSON Schema keywords, which MCP servers commonly emit. The line is drawn at the root of `input_schema`, where the API rejects `oneOf`, `anyOf`, and `allOf`.